**Postmortem: a Claude Opus 5 translation run planned with outdated numbers**

*What happened.* A team planned to send a 700,000-word archive to Claude Opus 5 (`claude-opus-5`) in one request and receive about 200K tokens of condensed translation. The plan had to be redrawn because both sizes exceeded what the chosen request allowed.

*Input error.* The planner assumed that 1M tokens holds about 750k words. That ratio belongs to models from before the tokenizer introduced with Claude Opus 4.7. On the current tokenizer, the 1M-token context window of Claude Opus 5 takes roughly 555k words, or 2.5M Unicode characters, so the archive was too large by about 145k words.

*Output error.* The job was written against the synchronous Messages API, where Claude Opus 5 stops at 128K output tokens. A higher ceiling of up to 300K tokens exists in beta, but only on the Message Batches API and only when the request carries the `output-300k-2026-03-24` beta header.

*Actions.*

1. Split the archive into parts that each stay below the 555k-word estimate.
2. Move long-output requests to the Message Batches API with the beta header.
3. Record fallback models that accept the same header for 300k batch output: Claude Opus 5.5, Claude Opus 4.8, Claude Opus 4.7, Claude Opus 4.6, Claude Sonnet 5.5, Claude Sonnet 5, Claude Sonnet 4.6 and Claude Haiku 5.5.
4. Replace the limits copied into the planning spreadsheet with a query to the Models API, which lets an application retrieve the limits and capabilities of Claude Opus 5 programmatically.